Reviewers using a cloud-configuration audit tool have dozens of half-finished threads on Claude Mythos 5. The developer's plan is to leave those threads on the old model until they close and start only new ones on the upgrade, fearing that the earlier reasoning would be lost.

The split isn't needed for that reason. Claude Mythos 5.2 reads the `thinking` blocks that Claude Mythos 5 produced, so a conversation moved from `claude-mythos-5` to `claude-mythos-5-2` keeps its earlier reasoning. Change the model ID and keep passing the blocks back unchanged, empty ones included. This works in one direction only: Claude Mythos 5 can't read Claude Mythos 5.2's blocks, and the API drops them. Confirm access first, as Claude Mythos 5.2 is available only to organizations verified through Anthropic's verification programs.